Someone who has voice recordings in Plaud AI and wants to search them, or pull insights out of them, with Claude's help can use a plugin built for that job. It links the user's recordings to Claude. The plugin is named Plaud, and its listing appears in the Claude marketplace at the address claude.com/marketplace/plugins/plaud.